**ReadResourceRequest and ReadResourceResult**

`ReadResourceRequest` is the message that a Model Context Protocol (MCP) client sends to an MCP server when it wants to read a resource, meaning data the server exposes for inclusion in prompts. The server answers with a `ReadResourceResult`, which contains the resource data. After that exchange, the application's code holds the content and can put it directly into a prompt for a model such as Claude.